**Q: Where do I actually go to save my old Dispatch data, and how long have I got before the option disappears?**

Use the computer you used with Dispatch, and in the Claude Desktop app open Settings > Desktop app. That is where Anthropic's December 11, 2026 changelog entry on retiring Dispatch in Claude Cowork says to save your data, where your organization allows it. The window is limited: the options stay for at least 30 days after your retirement notice appeared. That period counts from when your own notice appeared, and 30 days is the stated minimum.